Jun, an incident commander, opens a fresh Slack channel for a failing login service and invites @Claude. He wonders what he must type so it knows how his team handles oncall. With the claude-tag-oncall plugin, nothing is required. The `incident-init` skill is automatic: it runs by itself on Claude's first contact with an incident or alerts channel, which means when Claude is invited, first @-mentioned, or the channel has just been created. It loads the existing oncall memory there, the shared workspace notes that teams write through `oncall-init` in their monitoring channels. Jun's invitation is therefore enough. If he wants to trigger the load himself, the plugin's README gives a plain-language request for it: "@Claude load the oncall setup here".